Stale participant state, where an app's view of the participants is out of date, is a problem to avoid in an Android app built on the Zoom Video SDK. The recommended approach is to let the SDK's event streams drive the user interface. That advice comes from the Android design guidance in the Video SDK skill of the partner-built Zoom plugin, part of Anthropic's knowledge-work-plugins GitHub repository.